The `evaluated_permission` field is the first thing to read on an `agent.custom_tool_use` event, the event with which a Claude Managed Agents session requests a custom tool that your own code runs. Two values restrict what happens next. When the field holds `ask`, the call has to be confirmed before the tool executes. When it holds `deny`, your code leaves the call alone entirely: it does not run the tool, and it does not send a `user.custom_tool_result` event for that call either. The rule applies to PHP code using `$client->beta->sessions->events`.